The deploy script for a semiconductor distributor's internal pricing assistant switches live traffic over as soon as the workspace settings are saved. The developer assumes that the chosen bucket receives data from that second onward.

With Enterprise Frontier Safeguards (EFS), in beta on Claude Platform, add a waiting step. Until the bucket selection takes effect, Sealed Safety Data (encrypted prompts, responses, and model reasoning) might go to Anthropic-managed storage. This holds even for a new workspace, and even with a Legacy Zero Data Retention (ZDR) arrangement.

Send only test requests with no sensitive data, watch for the first new object under `slab/` or `safeguards-data/slab/` in the bucket, and wait 10 more minutes before real traffic.

One exception exists: an existing workspace on **Legacy ZDR** that is getting its first bucket. Until the selection takes effect, Anthropic retains no more of that workspace's data than on Legacy ZDR.